**How to list Claude Managed Agents agents with the Anthropic Terraform provider**

The Anthropic Terraform provider, in public beta at the source address `anthropics/anthropic`, includes a data source named `anthropic_beta_agents`. It returns Claude Managed Agents agents in a read-only attributes list called `items`. Its five arguments are all optional, so an empty block is a valid starting point.

```terraform
data "anthropic_beta_agents" "all" {}
```

Step 1: decide whether archived agents belong in the result. The Boolean `include_archived` defaults to false, so the empty block leaves them out. Set it to true to bring them in, then check each agent's `archived_at`, which records when the agent was archived and is null otherwise.

Step 2: narrow by creation time if needed. `created_at_gte` keeps agents created at or after a given time, and `created_at_lte` keeps those created at or before one. Both are strings, and both bounds are inclusive.

Step 3: cap the fetch. `max_items` is a Number giving the most items to fetch. Leaving it unset, or setting it to 0, fetches all items.

Step 4: add beta header values only if you have extra ones to send. The data source always sends `managed-agents-2026-04-01` in the `anthropic-beta` header, along with the provider's own `betas`. The data source's `betas` argument, a List of String, supplies further values on top of those.

```terraform
variable "window_start" {
  type = string
}

data "anthropic_beta_agents" "recent" {
  created_at_gte   = var.window_start
  include_archived = true
  max_items        = 50
}
```

The provider is beta pre-release software, and Anthropic notes that breaking changes may require updates to your configuration.